**Skills in the Zilliz plugin**

The Zilliz plugin, a Zilliz Cloud management plugin listed in the Claude plugin marketplace, contains 14 skills. According to its listing, those skills cover eight areas of working with Zilliz Cloud: cluster lifecycle, collection schema, vector search, index tuning, bulk import, RBAC (role-based access control), backups, and monitoring. Zilliz is the maker of the plugin.